**Q: I want our OpenTelemetry dashboards to show which skills, plugins and MCP tools get used in Claude Code. I assume getting those names means logging the tool inputs along with them?**

No, the names can be logged by themselves. Claude Code 2.1.352 added `OTEL_LOG_TOOL_NAMES`, which logs MCP, skill and plugin names without tool inputs. The names appear in three kinds of OpenTelemetry events: tool events, `skill_activated` events and `plugin_loaded` events.

For a usage dashboard like yours, `OTEL_LOG_TOOL_NAMES` is the option to reach for: it supplies the MCP, skill and plugin names in those events, and the inputs passed to tools are not part of what it logs.